**Finding out which repository failed authentication**

After a `repository_authentication_error` in a Claude Managed Agents session (beta, Claude API), a client can learn the URL of the repository that could not be cloned from `repository_url`. A null value means that the repository could not be identified, so code has to handle both a string and null. The same nullable field, alongside `message` and `retry_status`, is part of the other repository errors on `session.error` events: `repository_clone_error`, `repository_checkout_error`, `repository_not_found_error` and `repository_forbidden_error`.